A freelancer prototyping a trip-itinerary planner has just installed `ant`, Anthropic's CLI for the Claude API, on her desktop computer. Before sending a request she needs the tool to know who she is, and she would like to do that by signing in through her browser.

One command handles it:

```bash
ant auth login
```

This opens a browser-based OAuth flow, meaning an authorization sign-in completed in the browser, against the Claude Console. The credentials that result are stored locally on her machine, and `ant` uses them when it calls the Claude API. Her next step can be a real request:

```bash
ant messages create \
  --model claude-opus-5-6 \
  --max-tokens 1024 \
  --message '{role: user, content: "Plan two days in Lisbon"}'
```